# Questions and answers: precedent and success in the Clinical Trial Forecast skill

These answers describe `forecast_scope.md`, the prompt that has Claude write project.json for the Clinical Trial Forecast skill in the anthropics/life-sciences GitHub repository.

**What does a forecast typically rest on?**
The prompt lists five questions. They concern the control-arm response under the trial's design and population; the share of the earlier-phase effect that will carry into the trial; its design, analysis and powering; the safety, tolerability and operational risks that could end it; and the regulatory and clinical bar for success.

**How is carry-over from an earlier phase judged?**
It is judged from precedent pairs in the class and indication. Phase 2 to phase 3 pairs in the class are the model's anchor, which is why trials of the drugs in `registry.pathway_interventions` are pulled in any condition.

**How finely are drug classes split?**
The 10-30 entries in `registry.mechanism_classes` follow the granularity at which the literature compares drugs, so an antibody and a small molecule aimed at one target count as two classes. Claude does not write "other", "non-drug" or "unknown", since the tools add those.

**What makes another program a precedent regardless of indication?**
The field `registry.analog_features` records 3-6 such features.

**What exactly is simulated?**
The line in `simulation.target_description` takes the design, arms, N, primary endpoint and timepoint from the record. A list of 3-8 `considerations` tells the parameter sheet what to weigh, for example a change of population or dose between phases.

**Who defines success?**
The person does, word for word, if `question.md` contains a definition. Otherwise `simulation.success_definition` is "the trial meets its primary endpoint(s) per the pre-specified analysis".